A large task for Claude sometimes divides neatly into smaller parts that still cannot run side by side. Posting a video to social media comes after creating it, and creating it comes after writing the script. When subtasks are non-parallelizable like this and have to be completed one after another, the pattern that fits is a chaining workflow, which runs each subtask in sequence.